The BoldTrail plugin for Claude manages the property search alerts that belong to a contact. It can review those alerts, turn them on or off, change them or delete them. It can also return a link for setting up an alert in BoldTrail. Property listing search itself is not available through the plugin.